**Q: I want the underlying HTTP response and the parsed message from a single Claude API request in PHP. I copied my named arguments over to `->raw->create()` and that doesn't seem right. What's the proper form?**

Methods under `->raw` in the Claude API PHP SDK don't take named arguments. They take one array with the usual camelCase keys, such as `maxTokens`. What comes back is the HTTP response, and calling `parse()` on it gives the normal result, so one request serves both needs:

```php
$response = $client->messages->raw->create([
    'model' => 'claude-opus-5-6',
    'maxTokens' => 1024,
    'messages' => [['role' => 'user', 'content' => 'Hello']],
]);

$message = $response->parse();
```

You can read headers from `$response` with `getHeaderLine()`. The PHP SDK has no `withRawResponse()` method, so `->raw` is the way to reach the response.